**The Chatbot endpoint inventory in the Zoom plugin for Claude**

Anthropic's knowledge-work-plugins repository on GitHub contains a partner-built Zoom plugin, a Claude plugin for planning, building and debugging Zoom integrations. One of its skills, rest-api, has a reference file at `partner-built/zoom-plugin/skills/rest-api/references/chatbot.md`. The file calls itself the authoritative endpoint inventory for the Zoom Chatbot API and says it mirrors the official Zoom API Hub OpenAPI document for that product area. An endpoint inventory is a list of the operations an API offers, each with its HTTP method, path, summary and operation ID.

The file names two addresses. The canonical OpenAPI JSON is at https://developers.zoom.us/api-hub/chatbot/methods/endpoints.json, and the base URL for the API is `https://api.zoom.us/v2`. According to the file's notes, the methods and paths it lists are generated from the `paths` object of the official Zoom API Hub document.

The inventory is small. It counts 4 endpoint operations, 3 path templates and 1 tag. A path template is a URL path that may contain placeholders in braces, and a tag is a label that groups operations. The single tag is "Chatbot Messages", and its four operations send a chatbot message, edit one, delete one and handle link unfurls.

The file also states its own purpose, which is endpoint discovery and inventory. Orchestration patterns are found in the rest-api skill's `examples/` folder, and chatbot.md says that folder should not be treated as canonical for path names.